# What a hook returns in the TypeScript Agent SDK

A hook's return value in the TypeScript Agent SDK takes one of two shapes. An object such as `{ async: true }` fits `AsyncHookJSONOutput`. An object such as `{ continue: true }`, or one with a `decision` of `"approve"` or `"block"`, fits `SyncHookJSONOutput`. The name covering both is `HookJSONOutput`, declared as the union `AsyncHookJSONOutput | SyncHookJSONOutput`.

```typescript
const asyncResult: HookJSONOutput = { async: true };
const syncResult: HookJSONOutput = { continue: true };
```